A small business with no developers and a company building a full SaaS product can both create full stack applications and websites on the same vibe-coding platform, which is meant to be usable by anyone whatever their technical ability. That platform is Base44, and Anthropic's July 2026 customer story about it names those two kinds of customer as the ends of its range.